**Q: My sync job alerts "settings changed" whenever a Claude Tag channel's `updated_at` advances, but sometimes the diff is empty. Bug?**

That is expected in the Claude Tag API (beta, Claude Enterprise organizations only). A Slack channel's `updated_at` moves when a setting changes through the API, in claude.ai, or in Slack. It can also move because of a change that no response shows, which produces your empty diffs.

A later timestamp isn't proof that a setting changed. Use it as a signal to read the channel again, compare the settings, and alert only on a real difference. The field is `updatedAt` in the Java and PHP SDKs and `UpdatedAt` in the C# and Go SDKs.